**True or false: planning an upgrade on Claude Models on Google Cloud (Google managed)**

**"The Claude API retirement date for my model is also my deadline on Google Cloud."** False. Google sets the lifecycle dates for the models served on this offering, and those dates may not match the Claude API schedule. The current retirement date for a model is on Google Cloud's "Anthropic Claude models on Agent Platform" page.

**"Claude Fable IDs need an `@` date."** False. Claude Fable 5.2, 5.1 and 5 are passed as `claude-fable-5-2`, `claude-fable-5-1` and `claude-fable-5`, with nothing after the version.

**"Claude Mythos IDs follow the same numbering as Fable."** True. They are `claude-mythos-5-2`, `claude-mythos-5-1` and `claude-mythos-5`. The difference is access: Claude Mythos 5.2, 5.1 and 5 all have limited availability, while the Fable models carry no such mark.

**"Any customer can adopt Claude Mythos Preview."** False. It is a research preview, and Claude Models on Google Cloud (Google managed) makes it available to invited customers. Project Glasswing, at https://anthropic.com/glasswing, is where to learn more.

**"Updating the code for a newer model has to be done by hand."** False. Claude Code can carry out the migration. To move a project to the newest Opus model, enter:

```text
/claude-api migrate this project to the latest Claude Opus model
```

If the result targets Claude Opus 5.6, the Google Cloud project must have data sharing turned on or zero data retention approved for that model, or requests return a 403 error.